One space character is all that gets inserted between prompt parts when Anthropic's Python insurance chatbot for the Claude API merges them. Writing the prompt in pieces makes individual parts quicker to adjust, but the pieces are then combined into a single string. The company overview, two product descriptions, sample dialogues and guardrail rules go into a list, `" ".join` concatenates them, and the result is assigned to `TASK_SPECIFIC_INSTRUCTIONS`:

```python
TASK_SPECIFIC_INSTRUCTIONS = " ".join([STATIC_GREETINGS_AND_GENERAL, STATIC_CAR_INSURANCE, STATIC_ELECTRIC_CAR_INSURANCE, EXAMPLES, ADDITIONAL_GUARDRAILS])
```